Moving a workload between clouds doesn't cost you the ability to run Claude without up-front reasoning. On the AWS side, Claude Platform on AWS and Amazon Bedrock, bedrock-runtime included, offer it as stable. So do Microsoft Foundry, the Claude API itself, and Claude Models on Google Cloud in its Google managed and Anthropic managed forms. As for zero data retention (ZDR), the capability counts as eligible, though Covered Models are subject to restrictions. Claude Platform calls it turning off thinking.